**Do I edit the EFS Terraform to add read access for teammates? One of them also wants older versions of cases.**

Nothing that the Enterprise Frontier Safeguards (EFS) Terraform file creates has to change. Grant the access in your teammates' own IAM policies:

- `s3:GetObject` under `transcripts/` and the review folders
- `s3:ListBucket`, limited to those folders by an `s3:prefix` condition
- `kms:Decrypt` on the bucket's key

For earlier versions of a file, add `s3:GetObjectVersion` and `s3:ListBucketVersions` with the same limits. Give no S3 grant on any other folder, because that KMS key also encrypts the files of retained data.